**Q: Where does the LSEG plugin's `/analyze-bond-rv` get its data, and where does the know-how about rich versus cheap come from?**

Those come from two different places. For the numbers, `/analyze-bond-rv` uses LSEG tools covering bond pricing, yield curves, credit curves and scenario analysis, and it points to the plugin's CONNECTORS.md file for the available tools. For domain knowledge, the command refers to the `bond-relative-value` skill in the same LSEG Financial Analytics Plugin, which it cites for spread frameworks and for rich/cheap assessment. The command file itself, kept in the anthropics/financial-services GitHub repository, sets out the order of tool calls and the format of the report.